Whichever analyst is on shift, each investigation carries encoded domain expertise for log types from Okta, AWS CloudTrail, Entra ID and Crowdstrike. Once a detection fires, agents powered by Claude form hypotheses, run queries across log sources, correlate signals and write reports that include severity assessments and clear chains of reasoning. Anthropic's case study describes these investigation agents as part of the security platform built by Artemis.